**Q: We already have tools exposed through an MCP server. Must we write our own client to use them with the Claude API?**

That's one route, but not the only one. Claude Platform has a feature for connecting to Model Context Protocol (MCP) servers, called the MCP connector, and it's the one to look at when your goal is simply to connect to an existing server.

The alternative is building your own MCP client. For that, follow the Model Context Protocol guide to building a client at https://modelcontextprotocol.io/docs/develop/build-client. The two paths come from different places: the MCP connector is part of Claude Platform, while the client-building guide belongs to the Model Context Protocol site and covers a client that you write yourself.